Before connecting an identity provider to Claude Platform OAuth (beta), check how it signs JWTs. A provider set to `HS256`, `HS384`, `HS512` or `none` produces tokens that `auth.claude.com` won't accept, and so does any other unlisted algorithm. The acceptable choices are `PS256`, `PS384`, `PS512`, `ES256`, `ES384`, `ES512`, `RS256`, `RS384` and `RS512`. These nine are the client assertion signing algorithms, shared with the Workload Identity Federation (WIF) reference.